**PDF support: ZDR and HIPAA eligibility**

PDF support in the Claude Messages API (`/v1/messages`) is eligible for zero data retention, meaning both Legacy ZDR and the beta Enterprise Frontier Safeguards ZDR, and for HIPAA readiness. The HIPAA eligibility has a limit tied to delivery: it applies to PDFs sent inline through the Messages API. A PDF that goes through the Files API (`/v1/files`) doesn't get that eligibility.